**Q: We have no evals at all. Does that block every Claude API cost reduction?**

Only half of the toolbox is blocked. Cost levers come in two kinds. Free wins, such as prompt caching and batch processing, lower what you pay without lowering output quality, and they are safe to propose even with no eval. Tradeoffs exchange cost for intelligence: budgets, effort, model choice and multi-model architectures. Each one changes what the model can do, so each needs an eval before it is applied. The `/claude-api cost-optimize` workflow keeps going in your situation. It proposes the free wins, marks every tradeoff lever "needs an eval before applying", and asks what outcome check you can supply.